**Q: Right after our identity provider published a new signing key, Claude token exchanges failed briefly and then recovered without any change from us. What happened?**

You most likely hit the key cache. In Workload Identity Federation, issuers whose `jwks.type` is `discovery` or `explicit_url` have their JWKS (the public keys that verify JWT signatures) fetched and cached by Anthropic. After your provider publishes a new signing key, exchanges of tokens signed with that key might fail with a signature error for up to 1 minute while the cache refreshes. Publishing the key at least 15 minutes before signing with it avoids the gap. This self-recovery does not apply to `inline` mode, which has no automatic refresh.